A physiotherapist with a small practice is weighing two ways to get data out of her scheduling software. One is impressive and hands-off but fragile. The other is dull and dependable. If either stopped working, she would have no idea how to fix it.

Her choice matches a gotcha in the build-connector skill of Anthropic's Small Business plugin, titled choosing clever over boring. The skill's reasoning starts from her position: "The owner cannot debug anything. A clever integration that breaks in November is worse than a dull one that never does."

In the skill's good example, Claude steers away from a workaround that drives a tool's web interface, which breaks without warning when the page changes. It proposes a weekly CSV export done by hand, and it explains to the owner which option is the fragile one.